**Q: Is there a simple loop for shrinking an MCP tool's result list until it fits under a character cap?**

The mcp-builder skill's SDK v2 guide, in the anthropics/skills repository, shows one that halves the item list and renders it again until the text fits:

```typescript
let users = data.users;
let result = render(users);
while (users.length > 1 && result.text.length > CHARACTER_LIMIT) {
  users = users.slice(0, Math.ceil(users.length / 2));
  result = render(users);
}
```

`render(users)` builds the page and its text in the format that the caller requested, so the length checked is that of the text the tool sends. Each pass keeps the first half of the list, rounded up. The loop ends when the text is within `CHARACTER_LIMIT` or one item remains.